Orbit is a business named in Anthropic's case study on Amazon Q in Connect, the Claude-powered customer service assistant from Amazon Connect. The case study says that businesses like Orbit have reported 10-15% time savings on every customer contact. It credits these savings to AI-assisted support, and the figure is the one those businesses reported.